**Is there any difference between `developer` and `user`?**

*On self-hosted Claude Managed Agents they look identical, so I was going to make everyone a `developer`.*

Their access to agents, skills, sessions, vaults, memory stores, and environments is the same, but one case separates them. It arises when your server forwards session metadata to other services in request headers or agent tokens. A `developer` may set those forwarded keys to any value. A `user` who tries to set one receives a `403` error.

The receiving services might depend on the forwarded values, so making everyone a `developer` lets everyone choose them. Reserve `developer` for people you trust with that choice, and assign `user` to the rest.